An Enterprise Admin API key is what authenticates requests to the Claude Tag API. Put it in the `x-api-key` header on each call. The API answers `401` in two situations: the request has no such header, or the key in it is one the API doesn't recognize. In both cases the fix is to send an Enterprise Admin API key in that header. The Claude Tag API is in beta, and access is limited to Claude Enterprise organizations.